Priyanka runs events for a small theater company. In a conversation with Claude she turned off one connector tool because she didn't want it used there, then asked Claude to send her a summary of booking emails every morning. She wonders which of her apps the morning job will be able to reach.

What she set up is a scheduled task, a Claude feature on paid plans (Pro, Max, Ultra, Team, and Enterprise) that repeats work on a schedule. A task that runs in the cloud and was created from a conversation can use the connectors on her account, such as Gmail or Slack. The exception is any tool she turned off in that conversation, so the tool she switched off stays unavailable to the task. If she wants a future task to have a particular tool, she should leave it on in the conversation where she creates the task.